**I heard Block lets all its technical staff use the top models, not just a chosen few. True? If so, how do they stop people wasting them?**

True, as of October 2026. Bradley Axen, Block's Head of AI Capabilities, told Anthropic that anyone in a technical role gets full access to the most frontier models, because a big part of Block's strategy is to always work at the edge of what's possible. He also acknowledged the waste problem, calling the use of Claude Fable 5 to fix a typo in a README "a very bad use of resources." To address it, Block had been building an auto-selector that helps employees choose which model to use and when. He said multi-agent systems mixing larger and smaller frontier models help as well.